One case in a Claude app eval ends with the model refusing, and another ends because the harness broke. The refusal was graded, so the label explaining it stays with the result row, either inside `grade` or under `meta`. The broken-harness attempt still needs another try when the run resumes. Writing it to `results.jsonl` under its `(case, rep)` key, meaning case plus repetition, would block that retry forever, so it can go to an errors sidecar instead.